Whether a demand letter becomes a tracked matter depends on the user's call about materiality. If the user calls it material, the demand moves to `/litigation-legal:matter-intake`, with `source: demand-letter` pre-populated from the intake. If immaterial, nothing beyond the demand-letters record is kept. Alongside that decision the checklist notes what the heuristic said and why, citing demand type, exposure or counterparty type. This is the materiality call, the last part of the `/demand-draft` checklist in the litigation-legal plugin of Anthropic's claude-for-legal repository.